A team lead named Ingrid has an analyst who wants to link Claude to the company's automation platform. Her question before agreeing is simple: whose access will Claude have once it is connected, and how far will it reach?

For the Tines 3B connector in the Claude marketplace, the answer follows from how sign-in works. Each user signs in with their own 3B account over OAuth, the authorization method the connector uses. Because the sign-in is personal, Claude acts with that user's permissions across the spaces the user can access. When Ingrid's analyst connects, Claude works with the analyst's permissions in the analyst's spaces. If Ingrid connects with her own account, Claude acts with hers. To know what Claude can reach in the 3B tenant, she looks at what the signed-in account can reach.